Both Claude Console organizations and Claude Enterprise organizations are served by the Usage and Cost Analytics API, which provides token usage and cost data. It is the API to pick when the need is tokens and cost rather than product analytics. Product analytics, such as Claude Code productivity metrics or Enterprise engagement and adoption, come from the Claude Code Analytics API and the Claude Enterprise Analytics API.